An administrator sets an organization policy on Claude Platform and then notices that last quarter's workspace still has its old settings. That's expected: **Policy for new workspaces** doesn't change workspaces that already exist. The remedy is to turn on Enterprise Frontier Safeguards (EFS, in beta) for that workspace itself, from the Data retention page of the Claude Console. Two exceptions apply: EFS can't be selected for the Default Workspace, and workspaces handling protected health information shouldn't be moved to EFS.